**Headers for Update a Memory Store (Claude API beta)**

The Claude API's beta Update a Memory Store endpoint, `POST /v1/memory_stores/{memory_store_id}`, accepts three optional headers: `anthropic-version` (a string), `anthropic-beta` (an array of `AnthropicBeta` values) and `anthropic-workspace-id` (a string). Anthropic's example curl requests for the endpoint send these values for the first two:

```bash
-H 'anthropic-version: 2026-10-21' \
-H 'anthropic-beta: agent-memory-2026-07-22'
```